A developer at a property-management firm wants keyword search for her maintenance-ticket agent. The fraud example she found looks useful, but she has no transactions and does not want to adopt a whole demo to get one query.

She does not have to. In the Claude Cookbook's MongoDB Atlas recipe for Claude Managed Agents, each retrieval builder is a standalone Python function whose return value is a list of aggregation stages. That list can be handed to `aggregate` on her own collection:

```python
hits = list(coll.aggregate(build_lexical_pipeline(query, limit=3)))
```

She copies the one builder she needs, points the index name and projected fields at her own data, and calls it from the host-side handler behind one of her agent's custom tools. The recipe's fraud-review agent works the same way: its custom tools call these exact functions, so the lifted code is the code the example agent runs.